**Block and its AI capabilities team**

Block is a company that builds tools to help businesses and individuals participate in the economy. Those tools include Square, which serves sellers, and Cash App, which serves consumers. As of an October 2026 interview with Anthropic, Bradley Axen led AI capabilities at Block. His team builds end-to-end AI products, and it also partners with the Square and Cash App teams to build AI features that customers use.